**Q: We set up an MCP tunnel in claude.ai a while back, and I want to add a second host. I can't find any "Connect tokens" area on its page, though. Am I missing something?**

A missing **Connect tokens** section is one of the signs that you have a research preview tunnel. Check the tunnel's page in claude.ai. It is a research preview tunnel if any of these is true:

- The page shows a **Beta** badge.
- The page shows **Beta token**.
- The page has no **Connect tokens** section.

Research preview tunnels have their own upgrade guidance, titled "Upgrading from research preview". Read it first, before you start adding clusters or hosts to serve the tunnel in Claude Enterprise.